`mcp-tunnel` is the deployment directory used throughout the MCP tunnels quickstart on Claude Platform (research preview). It holds two subdirectories, `config` and `data`. On macOS or Linux, the developer creates it in bash, moves into it, and exports the tunnel's Domain and Token, both copied from the Claude Console:

```bash
mkdir -p mcp-tunnel/{config,data}
cd mcp-tunnel
export TUNNEL_DOMAIN=YOUR_TUNNEL_DOMAIN_HERE
export TUNNEL_TOKEN='eyJ...'
```

Windows PowerShell sets the same two variables as `$env:TUNNEL_DOMAIN` and `$env:TUNNEL_TOKEN`.